**`BetaDreamInput`**

`BetaDreamInput` is the type in the Claude API's beta Dreams feature for a source that a dream reads. A dream is an asynchronous job that produces a reorganized version of a memory store. The type has two variants: `BetaDreamMemoryStoreInput` for a memory store and `BetaDreamSessionsInput` for a set of sessions.

```
BetaDreamInput = BetaDreamMemoryStoreInput or BetaDreamSessionsInput
```